An outside contractor is building a seating-chart tool for a concert venue whose engineering team uses Claude Platform on AWS. The venue wants the contractor to work with the seating instructions uploaded for Claude while staying out of the ticket-pricing instructions.

Both uploads are custom Agent Skills, meaning folders of instructions, scripts and resources, and a custom Skill is open to its entire workspace. So the first step is to put seating and pricing in different workspaces.

The second step happens in AWS. On Claude Platform on AWS, the cloud provider's IAM controls access to workspaces, and therefore to the custom Skills inside them. An IAM policy can name a particular workspace to grant access to it or to deny access to it. The venue can grant the contractor the seating workspace and deny the pricing workspace.